**Troubleshooting missed alerts and misrouted messages in Claude Code projects**

These entries apply to Claude Code projects (public beta on Pro, Max, Ultra, Team, and Enterprise plans), where Claude takes work from one project conversation and runs each task as a thread.

**A thread asked a question and my phone stayed silent.** Confirm that **Projects** is turned on under **Settings > Notifications** in the Claude mobile app. If it is, turn it off and on again. At claude.ai/code, set **Phone and web** to **Only when I'm needed** in the project's **Project settings > Notifications**. Your phone might also not be notified while you're using the project on your computer, so switch to another app or browser tab there to be notified of new questions.

**The desktop app showed no notification.** The Claude desktop app shows none while you're viewing the project. Otherwise, by default, it notifies you when a thread needs your input, a thread hits an error, or Claude posts in the conversation. If you work in a browser, look for the dot on the side panel button at the project's top right.

**My follow-up never reached the thread I meant.** A follow-up in the project conversation gets to a thread only when Claude matches the two. Open the thread and write in its own message box, which delivers the message directly.

**Claude started a thread for a quick question.** Reply in the conversation with "Answer that here instead of starting a thread."

**I want to see findings before they turn into threads.** Phrase the request as "Tell me what's wrong in these repositories and don't fix anything yet."